**Restrict organization creation**

Restrict organization creation is a toggle under Security on the Organization and access settings page in Claude. It becomes visible once the organization's domain is verified, a step in setting up single sign-on (SSO). When enabled, it prevents users from creating new Claude or Console organizations using the organization's verified domains, and that restriction includes personal accounts.